# Code review: moving a remote MCP server from `.mcp.json` into TypeScript

A pull request moves a cloud-hosted Model Context Protocol (MCP) server out of a config file and into the options of a TypeScript Claude Agent SDK app. The team's `.mcp.json` held this entry:

```json
{
  "mcpServers": {
    "secure-api": {
      "type": "streamable-http",
      "url": "https://api.example.com/mcp",
      "headers": {
        "Authorization": "Bearer ${API_TOKEN}"
      }
    }
  }
}
```

The author copied `type: "streamable-http"` into the code unchanged.

**Comment 1, on the old file.** Nothing was wrong with it. JSON config files such as `.mcp.json` accept `"streamable-http"` as an alias for `"http"`. The `${API_TOKEN}` reference was valid too, since `.mcp.json` expands environment variables at runtime, both in `headers` and in `env`.

**Comment 2, change requested.** Use `"http"` in code. `McpHttpServerConfig`, the SDKs' type for HTTP server configuration, declares that value alone and not the alias.

**Comment 3, on the transport.** HTTP is a sound choice here, because HTTP and SSE are the transports meant for cloud-hosted servers and remote APIs. This server speaks streamable HTTP, so its `url` is paired with `type: "http"`. An SSE server would take `type: "sse"`.

**Comment 4, on authentication.** Keep the token in `headers`, which is where HTTP and SSE servers receive authentication. In TypeScript, build the value from `process.env.API_TOKEN`.

The approved version:

```typescript
const options = {
  mcpServers: {
    "secure-api": {
      type: "http",
      url: "https://api.example.com/mcp",
      headers: {
        Authorization: `Bearer ${process.env.API_TOKEN}`
      }
    }
  },
  allowedTools: ["mcp__secure-api__*"]
};
```

The wildcard `mcp__secure-api__*` matches the server key `secure-api` and auto-approves all of that server's tools.